A student named Ayumi is building a small web service to supply tools to a Claude Code plugin. She needs to know which requests will arrive, what to send back, and whether one call depends on the call before it.

Her service would be an HTTP (REST API) Model Context Protocol (MCP) server, configured with `"type": "http"`. According to the plugin-dev mcp-integration reference, `server-types.md`, the flow begins with tool discovery, a GET request that finds the available tools. Tool invocation follows as a POST carrying the tool name and parameters. The server replies with a JSON response containing results or errors. The reference describes the exchange as stateless, with each request independent, so Ayumi can treat every incoming call on its own.